Two uploads are needed before a proposal-writing Skill works both in claude.ai and in requests to the Claude API: a zip file for claude.ai and an upload through the Skills API (`/v1/skills` endpoints) for the API. Neither copy carries over to the other surface, whichever one came first. The API copy does reach other people, since every member of that workspace can access it. These behaviors are the cross-surface availability and sharing scope limits of custom Agent Skills.